Error handling for a streamed tool loop should allow for an uncommon ending: when a response fails to match your schema, some streams terminate with an API error. This happens in the mode that the beta Claude SDK tool runner selects on its own wherever that mode is available, although running without it is possible. That default mode is a message thread.